Years ago, Ingrid's IT team switched memory off in Claude Desktop on their cloud provider by listing `mcp__memory` in `disabledBuiltinTools`. While tidying the configuration for a move to Claude Enterprise, she considers deleting that line.

If she doesn't want Claude to copy memory notes, the entry must stay in the policy or profile. When a bootstrap server is what sends it, she copies it into the policy or profile. Claude also skips the migration of memory, a step Anthropic turns on per organization, on any computer whose Claude Code managed settings have `autoMemoryEnabled` set to `false`. Either method works only on Claude Desktop 20.24353.0 or later. Should Ingrid prefer to migrate memory, she removes the `mcp__memory` entry and has users restart Claude (third-party), meaning the app on the cloud provider, before she makes the configuration change.